In SEP-2106, a Final Model Context Protocol (MCP) proposal created on 2026-01-06, the optional `outputSchema` field that describes a tool's result has this TypeScript definition:

```typescript
outputSchema?: {
  $schema?: string;
  [key: string]: unknown;
};
```

The type names no `type` field at all. It supersedes an earlier definition that required `type: "object"` and allowed only `properties` and `required` beyond it. SEP-2106 preserves the design as accepted, whereas the current MCP specification and changelog state the authoritative requirements.